A sports-statistics site warms up its nightly job by sending one match report first, then sleeping a fixed two minutes before submitting the rest. All requests begin with the same long stylebook.

The warm-up follows the most cost-effective pattern for prompt caching with the Message Batches API: a batch with a single request, carrying the shared prefix and a 1-hour cache block, writes that prefix to the 1-hour cache for later requests to read. The fixed sleep is the weak part. Batch requests commonly need between 5 minutes and 1 hour, so a timer does not show that the write has happened. The developer has to monitor the first job to learn when it completes, then submit the remaining reports as soon as it does. Cache hits in batches are still best-effort.